**IPv6 egress in cma-sandboxes**

The `cma-sandboxes` Helm chart, which belongs to the Kubernetes recipe in anthropics/anthropic-cli, keeps IPv6 egress closed. Egress means outbound network traffic. This is not a default that can be overridden, because the chart has no setting that opens it. The egress values `egress.clusterCIDRs` and `egress.clusterIsPrivate` do not open it, and neither does the choice of `platform`.